**`anthropic.custom_tool_use` in Managed Agents traces**

`anthropic.custom_tool_use` is the OpenTelemetry span that records a custom tool being run during a Claude Managed Agents session, for example `anthropic.custom_tool_use list_issues`. The Anthropic SDK in your application emits it, not the Claude API. The same is true of each request's client span, such as the CLIENT span named `anthropic.sessions.events.send`. You get both kinds of span only if you set up SDK tracing; API tracing alone doesn't produce them.